**When, which, and what: the parts of a Claude Code hook**

Setting up automatic behavior with a Claude Code hook means answering three questions. At what point in the lifecycle should it apply? That answer is the hook event. Which of those events should actually trigger it? The matcher does that filtering. What should be executed? That is the hook handler. Event, matcher, and handler together form the three levels of a hook configuration.